Before/after transcript pairs appear two or three times in the final `/claude-api hillclimb` report for a Claude-powered app. Each pair shows the same prompt under the baseline and under the winning version, placed side by side. The cases are picked to illustrate the behavior that the changes were targeting. With them, the user sees the quality change directly and does not have to take the eval number on faith.